`/test-file` is an example Claude Code slash command in the command-development skill of the plugin-dev plugin (anthropics/claude-plugins-official). It runs the tests for the file passed as its first argument, `$1`, and then instructs Claude to analyze four things: which tests passed or failed, code coverage, performance issues and flaky tests. If failures are found, Claude is told to suggest fixes based on the error messages. A typical call is:

```
> /test-file src/utils/helpers.test.ts
```